**Q: If I enable the `computer-use` server in Claude Code, doesn't that hand Claude every app on my Mac?**

No. Enabling `computer-use`, the built-in MCP server that lets Claude see and control your screen from the Claude Code CLI, doesn't grant access to every app. Approval happens per session. The first time Claude needs a specific app in a session, a prompt appears in your terminal showing:

- which apps Claude wants to control
- any extra permissions requested, such as clipboard access
- how many other apps will be hidden, if Claude will take full control of your screen

You choose **Allow for this session** or **Deny**. Apps with broad reach, such as terminals, IDEs, Finder, and System Settings, carry an extra warning in the prompt that tells you what approving them grants.